The Common Room `watchlist` skill has two queries that involve web visits. For high-intent pages (pricing, docs, security, integrations), it queries Organizations with `groupWebVisitLastSeen` in the reporting window, filtered by `groupWebVisitPagesViewed` for those pages. For newly engaging people, it queries Contacts at watchlist accounts with `memberLastActivity` or `memberWebVisitLastSeen` in the window and requests `recentActivities` for dated activity. Neither result carries a visit date, so the skill reports "visited [pages] in the window" for accounts and "visited in the window" for contacts.